The workspace endpoint of Claude's Rate Limits API, in the Admin API, suits configuration audits because of its default output. Unless asked for more, it returns only overrides, meaning limit values stored on the workspace itself. Each returned value has a `source` field that records its origin, and in the default response that field is always `{"type": "workspace"}`. An audit job reads these overrides for each workspace and checks them against the values that the organization's provisioning automation expects to find there.